**Case study: a support assistant with two waits to watch**

An illustrative team runs a support assistant on the Claude API and wants it faster. They have an eval, a budget and a long list of changes, so they run a measured latency search. Their product lead cares most about how soon a reply starts to appear, has a target for that, and also insists that the full reply not take longer than a stated limit.

The team begins with no candidates at all. Their existing setup runs twice in parallel over the same eval tasks, and the spread between the two runs gives them the noise in seconds and the noise in quality. Only now can the rules carry numbers.

Rule 1 names the wait being measured, here the time until the reply starts, and the percentile at which it is read. The limit on the full reply goes into the same rule, because it is a second wait the user watches. It is held to the same test the team uses for the quality bar.

The target needs a definition too. The team writes that meeting it means the point estimate is under the target in every pass, where a pass is one interleaved run of the competing configurations and the baseline over the same tasks. A configuration that beats the target twice and misses once would not qualify under that wording.

Rule 2 records the quality bar as a number. The product lead chose one; otherwise the default would apply. The test beside it asks that the lower end of the interval over tasks be at or above the bar. One engineer proposes skipping a configuration that he expects to score poorly, and the team declines, since the bar governs what is kept and never what is tested.